You changed into the deployment directory of a Docker Compose MCP tunnel for Claude Enterprise because its tunnel client never connects. What you type next depends on the container's state. A stopped container leaves an error in `docker compose logs tunnel-client`, which you match against the tunnel client errors. A running one can be tested directly with the `doctor` diagnostic command:

```bash
docker compose exec tunnel-client /tunnel-client doctor --config /etc/tunnel-client/config.yaml
```